The skill in the Claude Code Setup plugin is read-only. When Claude uses it, the skill analyzes the codebase and recommends Claude Code automations such as hooks, skills and MCP servers, but it does not modify files. Anthropic publishes the plugin in the GitHub repository anthropics/claude-plugins-official, and its README describes the skill as one that "analyzes but doesn't modify files."